**Q: As an investigator I want to know how much say the sponsor gets before we submit. In a protocol drafted by Anthropic's clinical-trial-protocol skill, the sponsor can read the manuscript and ask us to hold off, correct?**

Correct. Under the publication policy in the clinical-trial-protocol skill (anthropics/healthcare repository), the sponsor reviews the manuscript for two purposes: to ensure accuracy and to protect confidential information. The sponsor may also request delays for patent filing or for confidentiality.

The length of the review period is not fixed by the skill. It appears as a placeholder, "[X] days," to be specified for the particular study, and 30-60 days is offered only as an example. This language sits in Section 10.11, Publication and Data Sharing Policy, of the preliminary protocol.